A two-person startup is making a market research assistant. Their task list includes wiring up a search service, writing a page downloader and hosting somewhere to run analysis code, and neither founder wants to operate any of it.

Server tools in the Claude API cover this kind of work. A server tool is one that Anthropic runs on its own infrastructure, and the group includes `web_search`, `web_fetch`, `code_execution` and `tool_search`. The founders see the results directly and handle no execution. Web search, for instance, is switched on by including `{"type": "web_search_20260209", "name": "web_search"}` in the request's `tools` list.

One condition applies. Results arrive directly unless Claude calls the server tool in the same group of parallel tool calls as a client tool, which is a tool the startup's own application runs.